**Four cURL options between the URL and the payload of a Bedrock call**

Authenticating a raw request to Claude on `bedrock-runtime` in `us-west-2` takes AWS credentials and a signature. Four options, placed after the model's `/invoke` URL, cover authentication and the content type:

```bash
  --aws-sigv4 "aws:amz:us-west-2:bedrock" \
  -u "$AWS_ACCESS_KEY_ID:$AWS_SECRET_ACCESS_KEY" \
  -H "x-amz-security-token: $AWS_SESSION_TOKEN" \
  -H "content-type: application/json" \
```

The last line marks the payload as JSON. The session token travels in the `x-amz-security-token` header, while the key ID and secret go to `-u`. Signing for Amazon Bedrock in that region is handled by `--aws-sigv4`.